Nadia renames an encryption key record from a deployment script and wants the script's log to confirm what was saved and when. She wonders whether the reply holds enough to do that.

The Claude API's Update External Key endpoint (`POST /v1/organizations/external_keys/{external_key_id}`) returns an `ExternalKey` object, the organization's CMEK external key config. An example 200 response looks like this:

```json
{
  "id": "ekey_01SDCCSbTxrXDpWc1phhtcfK",
  "attachment": {
    "type": "attached"
  },
  "created_at": "2024-10-30T23:58:27.427722Z",
  "display_name": "prod-us-key",
  "geo": "us",
  "provider_config": {
    "kms_arn": "arn:aws:kms:us-east-1:111122223333:key/abcd1234-5678-90ab-cdef-000011112222",
    "type": "aws",
    "region": "us-east-1",
    "role_arn": "arn:aws:iam::111122223333:role/anthropic-cmek"
  },
  "type": "external_key",
  "updated_at": "2024-10-30T23:58:27.427722Z",
  "user_profile_id": "uprof_01SDCCSbTxrXDpWc1phhtcfK"
}
```

Her script can log `id`, `display_name` and `updated_at` straight from this body. The same reply also carries `attachment`, `created_at`, `geo`, `provider_config`, `user_profile_id` and a `type` of `"external_key"`.